**Q: What files are in Anthropic's example-plugin for Claude Code, and what's each one for?**

The example-plugin in the `claude-plugins-official` repository is laid out like this:

```
example-plugin/
├── .claude-plugin/
│   └── plugin.json
├── .mcp.json
├── skills/
│   ├── example-skill/
│   │   └── SKILL.md
│   └── example-command/
│       └── SKILL.md
└── commands/
    └── example-command.md
```

Plugin metadata goes in `.claude-plugin/plugin.json`, and `.mcp.json` holds the configuration for MCP (Model Context Protocol) servers. Of the two skills, `skills/example-skill/SKILL.md` is model-invoked and supplies contextual guidance, while `skills/example-command/SKILL.md` is user-invoked and works as a slash command. The last file, `commands/example-command.md`, shows the legacy format for slash commands.